The comps-analysis skill, included in the market-researcher plugin of Anthropic's financial-services repository, gives industry-specific modifications for industrials and consumer companies. An industrials comparable company analysis should add backlog, order book trends and geographic mix, and emphasize ROIC (return on invested capital), asset turnover and cyclical adjustments. A consumer analysis should add same-store sales, customer acquisition cost and brand value, and emphasize revenue growth, gross margins and inventory turns.